An administrator hoping to block only ultracode in Claude Code while keeping dynamic workflows will find no managed setting for that. Capping effort doesn't achieve it either, since the cap merely lowers the effort level of a session that has ultracode on. Anyone with access can still run `/effort ultracode`. What does make ultracode unavailable is turning off dynamic workflows, the scripted multi-subagent runs, altogether.